A travel agency owner in a coastal town sells nearly every tour through chat messages and phone calls. Before she lets an AI assistant into her sales records, she wants to know whose name it would act under and how far it could reach. Her agency keeps those records in Supersei, which its listing in the Claude marketplace describes as "a sales CRM for teams that live on WhatsApp and the phone." A CRM is a system for tracking prospective customers. The Supersei CRM connector links that system to Claude. According to the listing, the connector lets Claude read and run her Supersei workspace on her behalf, as her, with exactly her permissions. Claude can both look at records and act on them, and its reach matches her own.